Beyond the Opus and Sonnet families, programmatic tool calling on Claude Platform supports eight more models. The feature lets Claude call your tools from code in a code execution container, using tool version `code_execution_20260120` or later. The Haiku entry is claude-haiku-5-5. Fable contributes claude-fable-5-2, claude-fable-5-1 and claude-fable-5. Mythos adds claude-mythos-5-2, claude-mythos-5-1, claude-mythos-5 and claude-mythos-preview. Claude Haiku 4.5 is not supported, although it accepts the tool version.